**Q: Our teams run Claude Code through different clouds: Amazon Bedrock, Claude Platform on AWS, and Claude Models on Google Cloud (Anthropic managed). Will one `advisorModel` value work across all three?**

Not on all of them. `advisorModel` selects the model that answers when Claude calls the server-side advisor tool, and it does nothing on providers where the advisor isn't available. Amazon Bedrock is one such provider, so the key has no effect for those teams.

On Claude Platform on AWS and on Claude Models on Google Cloud (Anthropic managed), the key requires Claude Code v2.1.300 or later, so check the installed version on those machines. Factor the timeline into your rollout as well: the advisor is deprecated and turns off starting in January 2027.